Calling Anthropic's organization webhooks endpoints at `/v1/organizations/webhooks` with OAuth is not possible when the `org:admin` token is bound to a workspace other than the Default Workspace. One remedy is a token with no workspace binding, obtained through the `ant` CLI. Three conditions apply to the login: the profile is new, `org:admin` is the only scope requested, and the base URL is given as `https://api.anthropic.com`. With `admin` as the new profile, the command is:

```bash
ant auth login --profile admin --scope "org:admin" --base-url https://api.anthropic.com
```